**Where MCP message definitions are authoritative**

Automated tooling that needs the message definitions of the Model Context Protocol (MCP) 2026-07-28 can consume `schema.json`, a JSON Schema kept in the modelcontextprotocol/specification repository on GitHub. That JSON Schema is a derived artifact, produced automatically from another file. Anyone checking the definitive form of an MCP message or structure goes to the file it is generated from, the TypeScript schema `schema/2026-07-28/schema.ts`, which MCP treats as its source of truth.